Prompts in an MCP (Model Context Protocol) server, the pre-built instructions that clients can request, bring four key benefits:

- Quality control: authors can test and refine prompts before users see them.
- Consistency: users get reliable results every time.
- Specialization: a prompt can be tailored to the server's specific domain.
- Reusability: multiple clients can use the same well-crafted prompts.